Street murals stitched into images 10,000 px wide feed a public-art catalog. Its developer reads `"transformations": {"oversized_image": "error"}` as a "hands off" switch, expecting Claude to take the file untouched at any size.

The setting on a Claude Messages image block does less than that: it turns a server-side resize into a rejection. Other preparation carries on as usual. Claude still converts the format, corrects the orientation and pads the image, and padding never discards content.

Nor does `oversized_image`, with either value, lift the hard limits. The cap of 8,000 px on the longest side and the stricter per-image limit on many-image requests are separate rejections. The 10,000 px mural is refused whether the block says `"error"` or `"downsize"`, so the catalog has to shrink or crop it before sending.